**What `allowed_tools=["Read", "Grep"]` approves**

In the Python Claude Agent SDK, `allowed_tools=["Read", "Grep"]` is an allow rule list that auto-approves calls to the `Read` tool and the `Grep` tool. One exception applies: reads from network paths are not auto-approved. No allow rule approves a file-reading tool's read from a network path, so listing the tool by name doesn't cover those calls. TypeScript writes the same setting with `allowedTools`:

```typescript
const options = {
  allowedTools: ["Read", "Grep"]
};
```